**Comparing two injection functions in the Zoom plugin's Android example**

The Android virtual-agent example in the Zoom plugin (`partner-built/zoom-plugin` in Anthropic's `knowledge-work-plugins` repository) defines two Kotlin functions that push JavaScript into a web view. Both build a `javascript:` string, clean it with `.trimIndent()`, and run it through `webView.loadUrl(js)`. They differ in the event they wait for and in what they do once it fires.

| | `injectJavaScriptFunction()` | `injectHandoffFunction()` |
|---|---|---|
| Purpose | Inject the native bridge | Relay a support handoff |
| Window event | `zoomCampaignSdk:ready` | `support_handoff` |
| Guard | Only if `window.zoomCampaignSdk` exists | None |
| Action | Assigns `window.zoomCampaignSdk.native` | Calls `AndroidHandoff.handleHandoff` |

The bridge function installs an object of handlers rather than forwarding anything itself. Its script reads:

```javascript
window.addEventListener('zoomCampaignSdk:ready', () => {
    if (window.zoomCampaignSdk) {
        window.zoomCampaignSdk.native = {
            exitHandler: { handle: function() { AndroidExit.handleExit(); } },
            commonHandler: { handle: function(e) { AndroidCommon.handleCommon(JSON.stringify(e)); } }
        };
    }
});
```

The handoff function forwards directly from its listener:

```javascript
window.addEventListener('support_handoff', (e) => {
    AndroidHandoff.handleHandoff(JSON.stringify(e.detail));
});
```

Payloads are where the three outgoing calls diverge. `exitHandler.handle` sends nothing, since `AndroidExit.handleExit()` is called with empty parentheses. `commonHandler.handle` sends the whole event as a JSON string through `AndroidCommon.handleCommon(JSON.stringify(e))`. The handoff listener also sends a JSON string, but it serializes only the `detail` field, `e.detail`, and not the full event object. Code on the receiving end of `handleCommon` therefore gets the serialized event, while code behind `handleHandoff` gets the serialized `detail`.